**Many quick messages to one Claude Code session**

Suppose one Claude Code session fires off a series of short updates in quick succession to another session on the same machine. When the series hits the amount that the receiver's inbox accepts, the next sends are turned away at the sender, with a refusal that identifies the burst. There are two ways forward: combine the remaining content into a single message, or wait before sending again. This sender-side refusal of rapid bursts is one of the built-in limits of cross-session messaging, and it holds wherever that feature runs.